**Do I need to be a paying Enrichley customer to use its Claude plugin? And do I have to expose my API key?**

The first belief is correct. The Enrichley plugin for Claude requires an Enrichley account, and that account must have an active subscription. On the second point, the plugin uses OAuth sign-in, and Enrichley says that this sign-in keeps your API key private. The subscription requirement is separate from the plugin's free items, which are quotes and previews within your free allowance, and from its credit charges for paid search and enrichment runs.